# Worked Example: One Seller, One Call, the Common Room Plugin

A seller uses Claude with the Common Room plugin, which is partner-built and lives in the anthropics/knowledge-work-plugins GitHub repository. This example follows the plugin's call-prep skill as the seller's connected tools change.

**Reading the plugin files.** Looking through them, the seller finds references such as `~~calendar` and `~~conversation intelligence`. These follow the pattern `~~category`. Each is a placeholder that stands for whichever tool the user connects in the named category, so the seller's own choice of tool fills it in.

**Before the call.** The seller wants the plugin to work with a calendar. They install a compatible calendar MCP (Model Context Protocol) server and check that it is authenticated. From then on, the plugin automatically detects the calendar and uses it when it is available.

**After the call, with no conversation intelligence tool.** The seller asks call-prep to log what came out of the conversation. The `~~conversation intelligence` connector is optional and nothing is connected in that category yet, so the skill asks the seller for notes instead.

**After a later call, with a tool connected.** The seller has since connected a conversation intelligence tool. This time call-prep logs what came out of the call by working from the call's transcript and analysis, which is the job that the `~~conversation intelligence` connector has in this skill.